**Worked example: a double charge**

This example applies the ticket-triage skill from the customer-support plugin (repository anthropics/knowledge-work-plugins) to one of the skill's own sample inputs:

```
/ticket-triage "I was charged twice for my subscription this month"
```

**Parsing.** Claude is told to extract five things. The core problem here is a billing error, and the symptom is a second charge in the same month. The message supplies no customer context such as account details, plan level or history. It also does not say whether the customer is blocked, whether production is involved or how many users are affected, which are the urgency signals the skill asks about. Of the listed emotional states (frustrated, confused, matter-of-fact, escalating), the wording reads as matter-of-fact.

**Category.** Billing covers payment, subscription, invoice or pricing issues, and its signal words include charge, subscription, refund, upgrade and downgrade. The message matches two of them. Account would fit a ticket about access, permissions, settings or user management, signaled by login, password, SSO or locked out. Integration would fit trouble connecting to third-party tools or APIs, signaled by API, webhook, OAuth or sync. Neither appears in this message.

**Output fields.** The template's Key Details block has this shape:

```
### Key Details
- **Customer:** [Name/account if known]
- **Impact:** [Who and what is affected]
- **Workaround:** [Available / Not available / Unknown]
- **Related tickets:** [Links to similar issues if found]
- **Known issue:** [Yes — link / No / Checking]
```

The Suggested Initial Response should acknowledge the double charge, set expectations and give a workaround if one is available. Internal Notes carry extra context for the agent picking the ticket up, reproduction hints if it is a bug, and escalation triggers to watch for.